**Q: Before I instrument anything, I want to understand the ideas behind observability. Does the Honeycomb plugin for Claude have anything conceptual, or is it all hands-on tooling?**

One of its skills is conceptual. The Honeycomb plugin, listed in the Claude plugin marketplace, includes `observability-fundamentals`, which deals with the first principles of observability. Its stated topics are wide events, high cardinality, the core analysis loop, events vs metrics vs logs, and how instrumentation connects to debugging. The hands-on work lives in other skills of the same plugin: `otel-instrumentation` covers OpenTelemetry SDK setup and sending data to Honeycomb, and `create-honeycomb-board` designs and creates a board (dashboard) with queries and SLOs.